Customer names stay with the platform during an Enterprise Frontier Safeguards (EFS) eligibility check, and so does the full customer list. Nothing of either is sent to Anthropic by the check, which runs on systems the platform owns. The platform may use its own tools as long as they apply the matching rules. Those rules are in the instructions for the matching script, and both script and instructions come from the Anthropic account team.